**Claude Models on Google Cloud (Anthropic managed): whose inbox gets the disabled-key notice?**

I manage our encryption keys, so I expect it's mine.

**Answer:** Probably not, unless you also did the setup. On Claude Models on Google Cloud (Anthropic managed), and likewise on Claude Platform on AWS, when a customer-managed key (CMEK) is revoked or disabled, Anthropic usually emails the person who completed your organization's setup. Elsewhere on Claude Platform, the email usually goes to the members who can manage encryption keys. A CMEK is the key you hold in your own key management service, with access through Enterprise Frontier Safeguards (beta) or Enterprise Data Controls. If that service is unreachable, rather than the key being revoked or disabled, no one is told.